**Message fields: `role`, `content` and `model`**

`role`, `content` and `model` describe who spoke, what was said and what served the turn in a Claude Enterprise Compliance API local session transcript (a session on a user's machine). `role` is `user` or `assistant`. `content` is an array of `text`, `tool_use` and `tool_result` blocks. `model` names the serving model on an assistant turn captured from the Claude API. It is `null` on user messages, and also on assistant messages whose `provenance`, the field describing how content was captured, is set.

```json
{
  "role": "assistant",
  "model": "claude-opus-5-6",
  "provenance": null
}
```